**Minimum content length for prompt caching**

The minimum content length for prompt caching with Claude is 1024 tokens, as given in Claude Academy's Claude with Amazon Bedrock course. The count is the sum of all messages and parts that come before the cache point, the marker that ends the cached region. A single "Hi there!" message falls short, so nothing is cached. "Hi there!" repeated about 500 times exceeds 1024 tokens and qualifies.